**I assumed the compliance log only shows the new value when our parent org gets renamed, so I've been storing old names myself. Do I need to?**

No. A `parent_organization_settings_updated` activity from the Compliance API (`GET /v1/compliance/activities`) reports both sides of each change. Entries in its `updates` array have `previous_value`, the setting's value immediately before the change, and `current_value`, its value immediately after. A rename appears as the entry with type `name`, where both fields are strings:

```json
{
  "type": "name",
  "previous_value": "Old Name",
  "current_value": "New Name"
}
```

The other entry kinds use the same two field names with different types (booleans or null, or arrays of strings), and for those kinds the fields are optional.